Which scopes belong on a key for a job that fetches project attachments and session data from the Compliance API, then deletes some content? Create a Compliance Access Key in claude.ai with two scopes. Deletes call for `delete:compliance_user_data`. Reads call for `read:compliance_user_data`, whose endpoint families are chats, files, projects, project attachments, sessions, users, and group members. A job that never deletes needs the read scope alone for these endpoints.